Kenji's support agent is connected to several MCP servers, each offering resources identified by a URI. He wants Claude to see what just one of them, a server he called `docs`, has on offer, and he isn't sure what to type in his tool list.

In the Python Agent SDK, the built-in tool that lists MCP resources is named `ListMcpResourcesTool`, with the `Tool` suffix included. That exact string goes into the options:

```python
from claude_agent_sdk import ClaudeAgentOptions

options = ClaudeAgentOptions(allowed_tools=["ListMcpResourcesTool"])
```

The tool has one input, `server`, typed `str | None`. It is optional and filters the resources by server name. A call limited to Kenji's server therefore has this input:

```python
{"server": "docs"}
```

When `server` is omitted, no server name filter is supplied.